**Q: How do the scopes for variables and variable groups line up in Zoom Contact Center?**

They follow the same pattern, with a different resource name. The Zoom plugin in Anthropic's knowledge-work-plugins repository lists these granular OAuth scopes in its `granular-scopes.md` reference:

| Action | Variable | Variable group |
|---|---|---|
| Create | `contact_center:write:variable:admin` | `contact_center:write:variable_group:admin` |
| Get | `contact_center:read:variable:admin` | `contact_center:read:variable_group:admin` |
| Update | `contact_center:update:variable:admin` | `contact_center:update:variable_group:admin` |
| Delete | `contact_center:delete:variable:admin` | `contact_center:delete:variable_group:admin` |
| List | `contact_center:read:list_variables:admin` | `contact_center:read:list_variable_groups:admin` |

Listing has a dedicated scope in both columns. The scope for getting one variable is `contact_center:read:variable:admin`, while the "List variables" endpoint is mapped to `contact_center:read:list_variables:admin`, and variable groups are split the same way.